Hoping to sidestep errors caused by trimming old messages, a logistics startup plans to route its Claude Fable 5.2 dispatch agent through Google Cloud, assuming the strictness belongs only to the Claude API.

The move will not help. Preserved thinking, the check that each `thinking` block still matches the system prompt, tools and earlier messages that produced it, also runs on Amazon Bedrock, Claude Platform on AWS, Google Cloud and Microsoft Foundry. The history edits need fixing wherever the agent is hosted.

The controls around the check are a separate question. Platforms that offer the related betas use the same beta header names, so no renaming is needed, but each beta's own page lists the platforms it covers. Before counting on a control such as `drop_block` on a given cloud, the team should confirm there, and in that platform's own documentation, that it is offered.